The `aud` claim of a client assertion, the JWT that authenticates your app in signing in with Claude (beta), must hold exactly the **Expected audience**. That value appears on the app's **Client authentication** tab once you click **Save** on the signed-JWT settings. Give each assertion a short lifetime that stays within your issuer's maximum, 1 hour by default. Anyone who intercepts one can use it until it expires.